A drone-survey company exposes its flight scheduler to an agent, with a pilot signing off on each booking. The pilot signs off, the app sends the approval, and then no flight is booked.

The scheduler is a custom tool, one that runs in your own system. In Claude Managed Agents (beta), a custom call whose `evaluated_permission` is `ask` needs two events. First comes the same `user.tool_confirmation` that other tools use. Once the call is allowed, your code runs the tool and returns a `user.custom_tool_result`. In Python, where `event` is the `agent.custom_tool_use` event and `call_tool` is your own function:

```python
client.beta.sessions.events.send(
    session.id,
    events=[
        {
            "type": "user.tool_confirmation",
            "tool_use_id": event.id,
            "result": "allow",
        },
    ],
)
client.beta.sessions.events.send(
    session.id,
    events=[
        {
            "type": "user.custom_tool_result",
            "custom_tool_use_id": event.id,
            "content": [{"type": "text", "text": call_tool(event.name, event.input)}],
        },
    ],
)
```

The app had stopped after the first event.